Someone who asks Claude for the same briefing, report, or summary again and again can stop rebuilding the request each time. After one description of the work, Claude handles it on the person's schedule and hands back the completed result on every run, and the same work can also be launched on demand. In Claude Cowork, this way of handing off repeat work is called a scheduled task, and it requires a paid plan (Pro, Max, Ultra, Team, or Enterprise).